Some Claude API features, such as the MCP connector and the advisor tool, are called from Go on `client.Beta.Messages.New`. Loading Agent Skills and returning to an earlier container are not among them. The Anthropic Go SDK offers both through the ordinary `anthropic.MessageNewParams` sent with `client.Messages.New`, where the `Container` field accepts the non-beta variants `OfContainers` (with skills) and `OfString` (a container id, no skills).

```go
withSkills := anthropic.MessageCreateParamsContainerUnion{
    OfContainers: &anthropic.ContainerParams{Skills: skills},
}
idOnly := anthropic.MessageCreateParamsContainerUnion{
    OfString: anthropic.String(id),
}
```